Freelance developer Amara has finished a new landing page for a client. She needs to publish it, send visitors from the old address to the new one, and keep a few paths closed off.

If the site is hosted on Opus Growth AI Server, the `ai-server` component of the OG Ads Manager plugin covers this work from Claude. OG Ads Manager is listed in the Claude marketplace, and its listing describes `ai-server` as handling the building, editing and publishing of sites on the user's own hosting server. It also names deploying a zip, rebuilding Next.js or Vite sites, redirects, blocked paths and headers.

Amara could deploy her page as a zip, add a redirect for the old address and set the blocked paths. The listing says every change to a website returns a preview first and applies only after the user confirms.